# Anatomy of an oc-status email

Every email drafted by the oc-status skill (litigation-legal plugin, Anthropic's anthropics/claude-for-legal repository) shares one skeleton, filled with matter-specific content. The parts draw on files kept under `~/.claude/plugins/config/claude-for-legal/litigation-legal/`: the log `matters/_log.yaml`, each matter's `matter.md` (posture and open questions) and `history.md` (recent events) in `matters/[slug]/`, and `CLAUDE.md` (directive style, signer, budget posture).

**Subject line.** The house convention comes from the outside counsel directive style in `CLAUDE.md`. The fallback is:

```
[Matter: [matter name]] — Weekly status update
```

**Tone.** That same directive style governs the voice. One department addresses its firms with "dear counsel" formality and another prefers first names and bullets, and Claude is instructed to match the style on file.

**Item 1, status.** The email asks what has moved and what is pending since the date of the last update captured in `history.md`.

**Item 2, upcoming deadlines.** It lists the deadlines on record and asks outside counsel to confirm the coverage plan and any dates to add.

**Item 3, decisions pending.** Open questions from `matter.md` that require outside counsel input appear here. When there are none, the item is left out and the list is renumbered.

**Item 4, budget.** The email asks where spending stands against the authorization in `matter.md` and whether there is any variance to flag. The cadence, which may be monthly, quarterly or on-request, follows the budget posture in `CLAUDE.md`.

**Item 5, specific ask.** This item is added only if material and relevant, and it is drawn from the open questions in `matter.md`. The skill's example reads: "Please send me the latest draft of the motion to dismiss before [date]".

**Signoff.** Name, role and contact come from the `CLAUDE.md` signer default for outside counsel directives.